An unenforceable schema, under the Claude API's server-side fallback beta, is one the requested model accepts but the API can't enforce on the fallback model. Examples are a schema with a keyword that isn't part of JSON Schema, and a request over the fallback model's schema limits, which are stricter on Claude 5.5 and earlier models. The API doesn't reject such a request up front. When the requested or a fallback model is later than Claude 5.5, you can receive the refusal with no further attempt, streaming or not.